**What is the General Translation connector for Claude, and who is it meant for?**

General Translation is an AI localization platform for software teams. Its connector, listed on the Claude marketplace, lets Claude work with your General Translation projects directly from a conversation. The purpose is translating and localizing your app, your docs and your files. From a chat, Claude can upload content, run translations, manage glossaries and publish results to the General Translation CDN. A software team that keeps its localization work in General Translation can therefore ask Claude to carry out those steps in the same conversation where the work is being discussed.